**`view=full` on list operations (Amazon Bedrock memory endpoints, beta)**

`view=full` tells the Claude API's beta memory endpoints on Amazon Bedrock to include the `content` of each `memory` or `memory_version` in the response. A memory is a text document at a path inside a memory store, and `content` is its text. On list operations, whose default for `view` is `basic`, choosing `full` comes with a page limit: each page returns at most 20 items.